**Where each audit finding lands in the plan**

Someone reviewing a move from a router and subagents to one agent loop needs each finding in a known place. The decision on an agent, with its reason and evidence, takes one line under Verdicts. Code that disappears as subagents fold into the main agent is listed under Glue. Agents given the `keep` verdict, whose full handoff stays, appear under "Left as it is, and why". Prompt notes, the Worklist and Open questions for owners hold the rest. Those six sections of `single-loop/PLAN.md` are completed during the audit step of Anthropic's single-agent-loop-kit.